`"ttl": "1h"` is the wrong setting in Claude prompt caching for continuous traffic and for agent loops whose turns generate in well under 5 minutes.

```json
"cache_control": {"type": "ephemeral", "ttl": "1h"}
```

In those workloads each request already refreshes the entry before 5 minutes pass, so the longer TTL (time-to-live) prevents no misses. Its only effect is a 2× write price, against 1.25× for the 5-minute TTL. Leaving out the `ttl` field selects the 5-minute default, which is strictly cheaper here.